# Entry Checks and Exit Checks Around Task 5 of initiating-coverage: A Comparison

Anthropic's initiating-coverage skill, in the anthropics/financial-services repository, places checks on both sides of Task 5 (Report Assembly), the step that produces the final equity research report in DOCX form. The checks before the task examine its inputs, and the check after it examines the finished document.

| | Before Task 5 | After Task 5 |
|---|---|---|
| Object examined | Work products of Tasks 1-4 | The assembled report |
| Financial model | Opens, has 5-year projections and Bull/Base/Bear scenarios | Report numbers match it exactly |
| Valuation | Price target, BUY/HOLD/SELL recommendation, completed DCF and comps | Not listed as a separate item |
| Charts | At least 25 files that open correctly | 25-35 embedded |
| Text and tables | Company research of 6-8K words | 30-50 pages, 10,000-15,000 words, 12-20 tables |
| Citations | Not listed | All are clickable hyperlinks |

DCF stands for discounted cash flow, and comps are the comparable companies analysis. Both come from Task 3, while the model comes from Task 2.

The chart check at the end of Task 4 (Chart Generation) goes into file-level detail. Charts must be saved at 300 DPI, which is print quality, and named in the pattern `chart_##_description.png`. They are packaged in a zip file, and a chart index lists all files with their categories.

A failed entry check has a defined consequence. When any of Tasks 1-4 is incomplete, the skill has Claude stop and name the tasks the user must finish first. Claude is not to fill gaps with placeholder content, substitute for missing sections or assemble a partial report, since the report needs every input to be publication-ready.